`too_many_requests`, `invalid_tool_input`, `max_uses_exceeded`, `query_too_long`, `request_too_large` and `unavailable` are the `error_code` values of the Claude API's web search tool. They appear in a `web_search_tool_result_error` object within a 200 response.

- `too_many_requests`: the rate limit was exceeded.
- `invalid_tool_input`: a search query parameter was invalid.
- `max_uses_exceeded`: the maximum number of web search uses was passed.
- `query_too_long`: the query is over the maximum length.
- `request_too_large`: the search request is too big, typically because of a long domain filter list.
- `unavailable`: an internal error occurred.